**CData Connect AI in the Claude marketplace**

CData Connect AI is an integration listed in the Claude marketplace at claude.com/marketplace/plugins/cdata-connect-ai. Its tagline reads "Managed MCP platform for 350 sources", and the page offers an "Add to Claude" option for people who want to use it.

MCP stands for Model Context Protocol, a way of giving Claude access to outside tools and data through a server. In the case of CData Connect AI, the marketplace listing describes a single server that is remote and fully hosted. Through that one server, the listing says, Claude can read, write, and act on more than 350 enterprise data sources in real time. Salesforce, Snowflake and NetSuite are the three it names as examples. The description therefore covers more than lookup: writing to a source and acting on it are stated alongside reading from it.

The listing also makes a competitive claim. It calls Connect AI the only managed MCP platform built with semantic intelligence, and it describes that intelligence as understanding the metadata of a customer's data and the relationships across systems. Metadata here means information about the data, as distinct from the records themselves. The stated purpose is multi-source analysis, in which a question draws on more than one system. The word "only" is the listing's own claim about the product.